A paralegal and a procurement manager each install the same legal tool, and the manager wonders why the heading on her drafts would differ from his. The explanation lies in how `/regulatory-legal:cold-start-interview`, the setup skill of the Regulatory Counsel plugin in Anthropic's claude-for-legal GitHub repository, records its first answers.

After asking who uses the plugin and checking what is connected, the skill tells Claude to write three sections immediately after the first section of the plugin's config, following the template:

```
## Who's using this
## Available integrations
## Outputs
```

`## Outputs` already exists, so Claude merges into it, and the work-product header becomes conditional on role. A lawyer or legal professional, which includes a paralegal under attorney oversight, gets "ATTORNEY WORK PRODUCT." A non-lawyer gets research framing and attorney-review checkpoints before regulator-facing steps.